**Q: Our security hook sometimes times out, and then the tool call goes through anyway. Can Claude Code be made to fail closed?**

Yes, starting with Claude Code 2.1.295. That release added `onFailure: "block"` for command hooks and HTTP hooks. With it set, a hook failure stops the action where it would otherwise have been let through. Three kinds of failure count: the hook can't start, the hook times out, or the hook exits with an unexpected code. Your timeout case is the second of these, so setting `onFailure: "block"` on that hook means a hung check holds back the action. The 2.1.295 changelog entry names command and HTTP hooks as the hook types that take the option.